The Agent SDK workshop (anthropics/agent-sdk-workshop) includes a list of ten agent ideas, each written as a one-line prompt, that work with the workshop's existing tool library. Every idea is mapped to one or more tool categories and one or more sub-agents. The tool categories that appear across the ten are `knowledge`, `schedule`, `memory`, `support`, `code` and `ops`. The sub-agents are `researcher`, `verifier`, `classifier`, `writer` and `summarizer`. Onboarding buddy, Deal desk and Runbook auditor are three of the ten.